**Applying for CVP or for models outside general availability**

An organization may want access to a model that might not be generally available, or may want to join the Cyber Verification Program, abbreviated CVP. Both fall under the verification programs that Anthropic offers, and access to them begins with an application. To find out which of these programs it can apply for, and to submit that application, the organization goes to Anthropic's Verification Portal.